Each answered item about a trial in the Clinical Trial Forecast skill is stored as its own JSON file carrying six things: the question, the structured answer, `answer_markdown`, confidence, sources and gaps. These files sit under `analyses/{{nct}}/items/`, with the trial's NCT id replacing `{{nct}}`. Before writing a trial's analysis document and card, Claude is told to read all of them, along with the `classification` and `index_row` in the registry summary `trials/{{nct}}.json`. That reading instruction comes from the `trial_checklist_condense` prompt in anthropics/life-sciences.